Raphael Allstadt, co-founder and CEO of the meeting intelligence company tl;dv, envisioned AI changing how organizations onboard people and transfer knowledge. In the Claude case study on tl;dv, he offered two scenarios. A person joining a new company could get up to speed from a few summaries, and a person taking over a customer account could instantly understand its full context. He called this "the future we're building with Anthropic."